**`seen`, `calls`, `states`, `tasks`: four collections in the Managed Agents tool loop (Python)**

`seen, calls, states, tasks = set(), {}, {}, {}` declares every collection that the reference custom tool loop for Claude Managed Agents keeps in memory. `seen` holds the IDs of processed events. `calls` maps an event ID to its tool-use event. `states` stores `allow`, `deny` or `closed` per call, and `tasks` holds running asyncio tasks. The first three come entirely from session events, so each connection clears them and refills them from `sessions.events.list(session.id)` on the beta sessions API. The loop needs Python 3.11 or later and `anthropic` 2.19.0 or later.